Lena hesitates before changing a setting in her study assistant. Exams are close, and she worries that a small edit will quietly alter how her other study tools behave.

The `/law-student:customize` skill, part of the law-student plugin in Anthropic's claude-for-legal repository, puts the explanation before the edit. When making a change, Claude is told to show the current value, ask for the new value, explain what changes downstream, confirm, and only then write the change to the config. "Downstream" means the plugin's other skills that are affected by the profile. If Lena adds a bar subject, for example, the explanation is that `/bar-prep-questions` will include it in rotation. She sees the old value and the consequences first, and the write to the config comes after her confirmation.